**Keeping Claude Code under existing cloud billing and compliance controls**

Some organizations want Claude Code usage to fall under cloud billing and compliance controls that are already in place. The matching API provider follows from which cloud that is. An Azure organization connects Claude Code through Microsoft Foundry. One that runs on GCP uses Google Cloud's Agent Platform. For AWS, the provider to choose is Amazon Bedrock.